Two accountants at the same firm compare notes. When one connected her work mail to Claude Desktop, a system window listed her accounts and everything worked. The other was sent to a web browser and got blocked. Their tenant enforces the Conditional Access policy *Require compliant device*.

Both use the local Microsoft 365 connector in Claude Desktop on 3P, which has two sign-in paths. On Windows and macOS, sign-in goes through the OS identity broker, the operating system's sign-in component, when the device is set up for it. Brokered sign-in shows a system account picker, and its tokens carry the device identity claim that device-based Conditional Access policies evaluate.

When the broker is unavailable, sign-in opens the system browser instead. Device-based policies block that browser sign-in unless the browser itself provides the device identity. The second accountant's device needs to be set up for the broker.